An analyst is preparing a briefing on how big health software vendors talk about AI, and she needs a named executive and a setting she can cite. One fit is the conversation between Seth Hain, SVP of R&D at Epic, and Jonathan Dahlberg, head of Anthropic's applied AI team. Epic is the healthcare technology company behind the MyChart patient software.

The two spoke at Anthropic's event "The Briefing: Enterprise Agents", where leaders from some of the world's largest organizations shared how they were scaling AI adoption. Their discussion covered three subjects: how Epic was deploying AI, what had surprised the company along the way, and what was ahead for healthcare in 2026. Anthropic published it as a customer Q&A, which notes that the conversation was edited for length and clarity, so her quotations should be described as coming from that edited version.